The console told Kwame, an IT administrator at a construction firm, that his gateway passed its test. Yet when the estimating team asks Claude for data in their Slack channel, the gateway answers 403.

The two results are consistent. In Claude Tag's federated agent access, the connection check sends a token for the **Control subject**, which is a reserved agent rather than any channel's agent. A gateway rule that accepts only specific agents and lists the **Control subject** passes the check, while it still rejects real agents that aren't on the list.

Kwame adds the estimating channel's full subject to the rule, after confirming that it starts with his **Subject prefix**, `wimse://identity.anthropic.com/org/<your organization ID>/agent/`. He keeps the **Control subject** listed with no access, as a gateway that pins exact subjects should.